How a customer-managed encryption key (CMEK) is validated for an Anthropic Workspace depends on the platform. Outside Claude Platform on AWS, the CMEK integration guide's key configuration contains a distinct value meant for validation. Claude Platform on AWS has none, and instead validates the organization's own key at attachment time against the Workspace's encryption compartment identifier, so a key policy relying on the compartment condition must already contain it. The Anthropic Terraform provider reports that identifier as `compartment_id` on the `anthropic_workspace` resource.